With a client meeting an hour away, an advisor worries that her sluggish estate-planning system will hold up the whole briefing. The `/pre-meeting` skill in Anthropic's Claude for Financial Advisors plugin is built so that it shouldn't. Once the household's identity is confirmed, the skill pulls from all connected data sources in parallel. Because the reads run side by side, one slow or missing system degrades only its own section of the prep document and leaves the rest intact.

There is one exception. When two connected systems could answer the same thing for the household, such as two CRMs or two portfolio platforms, that read is held back. It goes out only after the advisor names the book of record, meaning the system the advisor says to treat as authoritative for that data.